The objects that appear in your bucket after test requests to an Enterprise Frontier Safeguards (EFS) workspace are Sealed Safety Data. On Claude Models on Google Cloud (Anthropic managed), the EFS beta has you select one bucket under two settings: **Sealed Safety Data storage** and **Safety Case and Transcript storage**. The test objects relate to the first setting. Their arrival doesn't show whether Transcripts or Safety Cases arrive, so it's a mistake to read them as confirmation that all EFS data is being delivered.